# Code review: routing Claude Desktop EDR install events

A teammate submitted this Python filter for records that Claude Desktop sends to the team's OpenTelemetry collector about installing an endpoint detection and response (EDR) sensor in Claude's virtual machine (VM):

```python
def keep(event_name, severity):
    return severity == "error"
```

**Problem: successes disappear.** Claude Desktop sends at most one of two events per VM start. `lam_vm_edr_extension_install_failed` has severity `error`, but `lam_vm_edr_extension_install_completed` has severity `info`, so this filter discards every successful install. The collector does receive both events whenever `otlpDesktopLogLevel` is anything but `off`, the default `error` included. (Before Claude Desktop 5.1231.0, the completed event needs `info` or `debug`.) The loss happens in the pipeline, and the fix is to match on the event name:

```python
COMPLETED = "lam_vm_edr_extension_install_completed"
FAILED = "lam_vm_edr_extension_install_failed"

def keep(event_name):
    return event_name in (COMPLETED, FAILED)

def describe_failure(attrs):
    kind = attrs.get("edr_outcome_kind")
    reason = attrs.get("edr_outcome_reason")  # can be absent
    return f"failed install: {kind} / {reason}"
```

**Handling failures.** Every record carries the user attribution identity. A failed record adds `edr_outcome_kind`, which is one of `switched_off`, `refused_host`, `refused_guest`, `script_failed` or `unknown`, and `edr_outcome_reason`, which explains the cause within that kind. The code reads the reason with `.get` because it is missing when Anthropic switched the integration off for every vendor. There is also no fixed list of reasons in the code, since new values can appear as Claude Desktop changes, and any unrecognized value counts as a failed install.

**Repeated records.** The completed event means the VM reported `install.sh` exiting 0 and Claude Desktop accepted it. Any other ending produces the failed event, and a lasting cause produces it again at each start.